**How do I show executives that Claude Enterprise is paying off? My charts alone aren't landing.**

Put stories next to the numbers. Anthropic's administrator guide for Claude Enterprise advises pairing quantitative data with qualitative examples, such as short case studies from team leads that illustrate real impact. The quantitative side can draw on adoption data from the Admin dashboards and API and on productivity gains, like hours saved, measured through user surveys. Then make the reporting recur: set a regular cadence, for example quarterly business reviews, so that stakeholders stay informed about what the deployment is delivering.